Hours into a large refactor, Lena's Claude Code session stops with a `400` saying `prompt token count of N exceeds the limit of M`, and it doesn't shrink the conversation and try again. Her organization's LLM gateway, a proxy in front of the model provider, enforces a smaller context than the model's native window and rewrites the upstream error in its own words. When Claude Code doesn't recognize the rewritten text as a too-long error, it doesn't compact and retry automatically.

To recover the session, Lena:

1. Runs `/rewind`, selects the prompt that first returned the error, and restores the conversation.
2. Clears the input and runs `/compact`.
3. Rewinds further if that fails too.